An organization-owned plugin with its own organization-wide installation setting ignores changes to its marketplace's default. To make it track that default again, now and through later changes, an administrator removes the plugin's own setting. Group-level settings survive the removal, and `organization_installation_preference_inherited` turns `true` to show that inheritance has resumed. In the Plugins API, which is available to Claude Enterprise organizations, the request is `DELETE /v1/organizations/plugins/{plugin_id}/installation_settings/{target}` with `{target}` set to the literal `organization`.